**Staged rollout plan for Inference hooks**

This plan takes a Claude Enterprise organization from no inspection to enforced verdicts from its AI security server, the service that answers allow or deny.

**Stage 1: unlock.** An owner turns on **Allow for your organization** in the **Inference hooks** section of **Organization settings** > **Data and privacy**. The settings page opens from that section and isn't listed in the settings nav. Traffic is unaffected: the switch forces **Enforce verdicts** off, even where enforcement used to be on, and the control remains off with a **Requires endpoint** badge until an endpoint is saved.

**Stage 2: probe.** While **Enforce verdicts** is off, nothing is inspected and no live prompts reach the server. Run **Test connection**, which sends a synthetic prompt to the URL and headers in the form, and read the verdict. A deny here may expose a server that rejects everything by default. A pass says nothing about files: no file frame is sent, so file inspection and large request bodies remain unproven.

**Stage 3: observe.** Set **Mode** to **Shadow mode** and turn **Enforce verdicts** on. Checked items now flow to the server and verdicts come back, yet a deny stops nothing. This option is a rollout aid and does not define failure behavior.

**Stage 4: enforce.** Change **Mode** to **Allow the request** or **Block the request**. From this point a deny blocks the request under either choice. The two differ in what occurs while the server is unreachable or its verdicts time out: the first lets the request proceed uninspected, and the second stops inference.